An absent SSH sign-in helper, the program that Claude Desktop uses to display OpenSSH prompts, has a different remedy on each platform. Users on macOS or Linux get it back through a reinstall of the app. Windows calls for an update, because an uninstall or reset of the MSIX package risks losing the data it holds. To confirm the diagnosis on the card "Claude's SSH sign-in helper isn't working on this computer", open **View details** and look for `it is missing` on the `What failed:` line.